**Q: The Zoom SDK handed me error code 0, so something went wrong, right? I've been hunting for the bug all morning.**

Probably not. The error code reference in the Zoom plugin for Claude, in Anthropic's knowledge-work-plugins repository, lists 0 as success, not an error. Its troubleshooting table advises checking the SDK docs because 0 often means success. These are the codes it gives for all platforms:

| Code | Meaning |
|---|---|
| 0 | Success (NOT error!) |
| 1 | Generic error |
| 2 | Invalid argument |
| 3 | Invalid token |
| 4 | Timeout |

Codes 1 through 4 are the failures in that cross-platform set: a generic error, a bad argument, a bad token and a timeout.